**Building a session browser in TypeScript**

Developers who want a conversation history sidebar but write TypeScript do not need to switch to Python. Listing past sessions and forking one into a new branch are offered in both languages of the Claude Agent SDK, because the session management API is the same in each. The TypeScript versions use camelCase names, so the listing function is `listSessions` and the forking function is `forkSession`, corresponding to `list_sessions()` and `fork_session()`. The package that provides them is `@anthropic-ai/claude-agent-sdk`.